**Decision guide: does the Padlet connector for Claude fit the job?**

Padlet is a visual board platform on which teachers, students, and teams gather content, organize it, and share it. Its collaborative boards are known as padlets. The questions below help match a task to what the Padlet connector for Claude offers.

**Which format is the board in?**
If the board uses Sandbox, Padlet's whiteboard format, expect gaps, because the connector does not yet fully support Sandbox. Boards in Padlet's other formats work with the connector.

**Is the task grading?**
The connector lets users grade student submissions. It can also sync those grades to a learning management system (LMS), provided the LMS is connected. The sync runs via LTI, and Canvas and Schoology are the examples given in the connector's Claude marketplace listing.

**Is the task administering a library?**
A group of capabilities is meant for school and team library admins. An admin can use the connector for any of these areas:

- membership and invitations
- per-role permissions
- single sign-on (SSO) configuration, covering both OAuth providers and SAML
- approved email domains
- content safety
- allowed attachment types

**How do the answers combine?**
A teacher grading work on a non-Sandbox padlet is within the supported formats and can send grades to a connected LMS. A teacher whose board is in Sandbox format should not count on full support yet.